# Worked Example: Planning a Container for a Python Agent

A team has written an agent with the Python version of the Claude Agent SDK and needs to decide what goes into its container.

**Where will it run?** The team wants process isolation, limits on resources, control of the network, and a filesystem that is ephemeral, all of which a sandboxed container provides. A sandbox-as-a-service provider would operate the infrastructure for them. They prefer to run the software themselves, so they look at the self-hosted options, which include Docker, gVisor, and Firecracker, and they pick Docker.

**Which runtime?** The Python SDK needs Python 3.10 or later. Had the agent been written with the TypeScript SDK, the requirement would be Node.js 18.14 or later.

**Is Node.js needed for the CLI?** The SDK spawns a `claude` CLI subprocess, so one engineer proposes adding Node.js. That is unnecessary. For most installs the Python SDK, like the TypeScript SDK, bundles a native Claude Code binary, and the spawned CLI needs no separate Node.js install. Certain installs do require native Claude Code to be installed separately, so the team checks the Agent SDK quickstart's install note to see whether theirs is among them.

**How is the CLI upgraded?** The bundled binary is tied to the version of the SDK package. Getting a newer CLI therefore means updating the SDK.

**Are patch updates safe to apply automatically?** Not without a look. A patch release can contain breaking changes, so the team adds a step to its process: read the Python SDK changelog before each update. A TypeScript project would read the TypeScript SDK changelog.